**Q: Overriding a session's model with fast mode stopped working after our upgrade from self-hosted Claude Managed Agents 0.16.0. We call models through Microsoft Foundry. Bug?**

It's an expected result of the upgrade. For deployments coming from 0.16.0 or earlier, agents need updating to meet the fast mode requirements if they use fast mode with Claude Opus 4.8, or with any model on Amazon Bedrock, Microsoft Foundry, or a `bedrock-invoke` model gateway. Foundry puts you in that group whichever model you pick.

Until the requirements are met, you can't override a session's model with fast mode, and you can't save such an agent. Check your existing fast mode agents too: they run at standard speed and report no error.